**Q: Coming from Python, where I write `max_tokens` and `max_iterations`. What does creating the tool runner look like in PHP?**

The PHP SDK's tool runner, which is in beta, takes camelCase named parameters, so those two become `maxTokens` and `maxIterations`:

```php
$runner = $client->beta->messages->toolRunner(
    maxTokens: 1024,
    messages: [['role' => 'user', 'content' => 'Is it raining in Seattle?']],
    model: Model::CLAUDE_OPUS_5_6,
    tools: [$getWeather],
    maxIterations: 10,
);
```

Here `$getWeather` is a tool you defined earlier, and `maxIterations` bounds the loop. The camelCase spelling carries over to the arrays used later: read the output budget with `$runner->getParams()['maxTokens']`, and change it with `$runner->setMessagesParams(['maxTokens' => 2048])`. Calling `setMessagesParams()` inside the loop also makes the runner skip its automatic append for that turn.